Plan sign-off is the minimum approval an eval hill-climbing loop needs before it starts. Hill-climbing improves a Claude-powered app against a fixed eval: run it, read the failures, change the codebase, run it again. The plan submitted for a clear yes has three pieces. A scope table lists what will and won't change. A decision settles who applies each round's changes. A short approach paragraph describes how the loop will run. No files are touched until the user agrees, and the plan is produced by default, without the user having to ask.